Noor keeps an old Python automation script alive for a publishing house. It flattens structured messages into one long string before sending them to Claude, and it has once been pointed at a working folder that someone had deleted. She wonders whether upgrading the library would help with either problem.

Version 0.0.16 of the Python Claude Code SDK, which became the Claude Agent SDK in 0.1.0, addressed both. It let the `query()` function accept Message input, not just string prompts, so flattening is not her only choice. It also began raising an explicit error if the cwd, the current working directory, does not exist. On 0.0.16 or later, Noor can pass Message input to `query()`, and a missing folder is reported through that explicit error.